Kofi, a student intern at a robotics shop, has to write a mock response so his tests for a job-lookup tool can run offline. He needs realistic field names for a job in a self-hosted environment.

The example 200 response of the Claude API's beta Get Work Item endpoint, `GET /v1/environments/{environment_id}/work/{work_id}`, gives him a template. Leaving its lifecycle fields such as `created_at` aside, it looks like this:

```json
{
  "id": "id",
  "data": {
    "id": "id",
    "type": "session"
  },
  "environment_id": "environment_id",
  "metadata": {
    "foo": "string"
  },
  "secret": "secret",
  "state": "queued",
  "type": "work"
}
```

The top-level `type` is `"work"`, while the nested `data` object has an `id` and a `type` of its own, here `"session"`. `metadata` holds key-value pairs, and `state` shows `"queued"` as an example value. Although `secret` is in the response, this endpoint rejects it as a credential and accepts a Claude API key.